**Q: I'm building my first FHIR server. Can a search endpoint just return a plain JSON array of matching patients when the result set is small?**

Not if you follow the fhir-developer skill in Anthropic's Claude for Healthcare plugin (GitHub repository anthropics/healthcare). Its pagination reference states the rule without an exception for small result sets: "All search results MUST support pagination. Return a Bundle with navigation links." A Bundle is the FHIR resource that wraps the matches, and navigation links are the URLs inside it that identify the current page and, where they exist, pages such as the next or previous one. So even a short list of patients goes back inside a Bundle with links. The plugin itself is marked experimental and is provided as-is for evaluation against test or sandbox systems.